The owner of a dog-grooming chain likes the chatty tone of her appointment reminders and worries that accepting the developer's update means losing it. The reminders come from the Claude API, and the update bundles a move to a different Claude model with several wording edits found through `/claude-api hillclimb`, which iterates on an app against a fixed eval.

The final report lets her take part of the diff, because each applied change carries a tag. `[REQUIRED]` marks a change that fixes something broken, for example a parameter that errors on the target model. `[TUNE]` marks a judgment call that improved the score but that the owner could reasonably decline. Here the parameter fix is `[REQUIRED]`, while the edit that trims the greetings is `[TUNE]`. She can merge the first and turn down the second.